**Reading or removing a spend limit in Rust**

To remove an organization spend limit with anthropic-sdk-rust, Anthropic's Rust SDK, the request is `DELETE /v1/organizations/spend_limits/{spend_limit_id}`; the method is `delete(SpendLimitDeleteParams)`, and its result type is `SpendLimitDeleteResponse`. Fetching a single `BetaSpendLimit` from `GET /v1/organizations/spend_limits/{spend_limit_id}` is the job of `retrieve(SpendLimitRetrieveParams)`. A `Page<BetaSpendLimit>` from `GET /v1/organizations/spend_limits` comes through `list(SpendLimitListParams)`. All three methods live on the beta resource `client.beta().organization().spend_limits()`.

```rust
// params: SpendLimitDeleteParams
let response = client
    .beta()
    .organization()
    .spend_limits()
    .delete(params)
    .await; // SpendLimitDeleteResponse
```